A sales operations analyst notices that the same company appears twice in her team's CRM (customer relationship management system), that some entries are out of date, and that a note should be left for a colleague. She wants to know whether Claude has tools for this cleanup.

The Clarify plugin for Claude, listed in the Claude marketplace, includes a set of record and data tools for the Clarify CRM:

- `get-records`
- `create-records`
- `update-records`
- `merge-records`
- `query-data`
- `add-comment`

It also includes `get-current-user` and `get-schema`, a schema being the structure of the stored data. By their names, `merge-records` matches her duplicate entries, `update-records` the outdated ones, and `add-comment` the note. The listing says users work with their CRM using natural language, so after connecting Clarify she describes each job in conversation with Claude.